**Q: Copy-pasting the token replacement commands for our Claude Enterprise MCP tunnel. They all say `mcp-tunnel`, but ours was installed as `tunnel-eu`. Do I only change the namespace flag?**

Change more than that. Unless a step says otherwise, the Helm commands for replacing a connect token assume the install name `mcp-tunnel` and the values file `values.yaml`. An install with another install name uses that name wherever `mcp-tunnel` appears in its steps and commands, and this includes the steps on linked pages, such as applying the change. The check that prints the Secret each pod reads therefore changes in two places:

```bash
kubectl -n tunnel-eu get pods -l app.kubernetes.io/instance=tunnel-eu,app.kubernetes.io/component=gateway \
  -o jsonpath='{..env[?(@.name=="TUNNEL_TOKEN")].valueFrom.secretKeyRef.name}'
```

With several installs, repeat the substitution with each install's own name.